**`time_bucket_width` and `group_by[]`**

In the Claude for Government Analytics API (beta), `time_bucket_width` splits rows by time: `1d` for UTC days, `1h` for hours. Without it, a row covers the whole requested range, and with it, `ending_at` is required. `group_by[]` splits rows by any of `actor` (the member), `product`, and `model`; when it is omitted, a row is a total. This query string asks for daily rows per model:

```
starting_at=2026-10-31T00:00:00Z&ending_at=2026-11-07T00:00:00Z&time_bucket_width=1d&group_by[]=model
```